**Adding an administrator who has no account yet**

A person without an account won't turn up in the admin search in Claude for Government, which covers only active accounts. As long as single sign-on has not been connected, a tenant administrator can still add them using an address at a verified domain. That address goes under **Not in the search? Add by email address** on the Admins page, followed by a click on **Add tenant admin**. The newly added person then requests an emailed sign-in link.